To make the first real adaptive-thinking request on the Claude API find a cache entry already waiting, the warm-up call has to render the same prompt prefix as that request. Since thinking and effort settings are part of the rendered prompt, the `max_tokens: 0` pre-warm repeats whatever values production sends. For traffic that runs with high effort, the Python SDK arguments look like this:

```python
max_tokens=0,
thinking={"type": "adaptive"},
output_config={"effort": "high"},
```

These values are examples. Traffic with another effort level needs that level in `output_config`, alongside its own `thinking` value.